Claude Models on Google Cloud (Anthropic managed) and Microsoft Foundry (hosted on Anthropic) both carry programmatic tool calling, the feature that has Claude run your tools from code in a code execution container. In the Messages API on either platform, it works with Claude Fable 5.2, Mythos 5.2, Fable 5.1, Mythos 5.1, Fable 5, Mythos 5, Opus 5.6, Opus 5.5, Opus 5, Opus 4.8, Opus 4.7, Opus 4.6, Opus 4.5, Sonnet 5.6, Sonnet 5.5, Sonnet 5, Sonnet 4.6, and Haiku 5.5. Claude Mythos Preview is not among them.